`resource_metadata` and `scope` are two parameters of the `WWW-Authenticate` header that an MCP server sends with a 401 response under Model Context Protocol (MCP) authorization for HTTP-based transports, version 2026-07-28. The first gives the URL of the Protected Resource Metadata document, and the second names the scope that the resource requires.

```http
HTTP/1.1 401 Unauthorized
WWW-Authenticate: Bearer resource_metadata="https://mcp.example.com/.well-known/oauth-protected-resource",
                         scope="files:read"
```

Here the required scope is `files:read`.